**Troubleshooting: a new Claude account is refused after an earlier account was deleted**

**Symptom.** You deleted a Claude account, and you are now trying to create a new one with the email address that you used before. Instead of a new account, you get this message:

"The email you used is either associated with an existing account or an account that was active within the last 30 days."

**What the message says.** The wording names two conditions, and both concern the email address that you entered:

1. The address is associated with an existing account.
2. The address is associated with an account that was active within the last 30 days.

The conditions are joined by "either" and "or", so the message presents them as alternatives and does not say which of the two applies to you.

**Cause.** Claude shows this message when two things are true together. You have a deleted account, and there have been multiple attempts to create new accounts with the same email address.

**How to confirm that this entry matches your case.** Check these three points:

- The text on your screen matches the message quoted above, including the reference to the last 30 days.
- You had a Claude account earlier, and that account was deleted.
- You have tried more than once to create a new account, entering the same email address each time.

When all three hold, the deleted account combined with the repeated attempts explains the message.